**`available_tools_limit_exceeded` in the Claude Messages API**

`available_tools_limit_exceeded` is an error code that the Claude Messages API returns with HTTP status 400. It means that the tools available after a message exceed a limit, either on their number or on their size. The error's `details` is an `AvailableToolsLimitExceededErrorDetails` object, whose one field repeats the code:

```
error_code: "available_tools_limit_exceeded"
```